**When a permission policy depends on your own code**

A permission policy that takes effect only if your application acts on the outcome of every call applies to one kind of tool in the Claude Managed Agents beta. These tools execute inside your application, outside the sandbox, so the code you write is what bounds them. If that code ignores a call's outcome, the policy does not limit the tool. The tools in question are custom tools.